`skill.md` is the guide file of the Linear × Claude Managed Agents quickstart in anthropics/claude-quickstarts. It holds the mental model, gotchas, setup checklist and debugging notes. One part of it, titled "Issue text is untrusted input", covers what a Linear mention can make the agent do. The quickstart's README points readers to that part under its heading "Before you expose it".